The Notion connector in the Claude marketplace includes tools for creating and changing pages as well as tools for comments. The page tools include:

```
notion-create-pages
notion-update-page
notion-duplicate-page
```

Its comment tools are:

```
notion-create-comment
notion-get-comments
```

The first page tool uses the plural "pages" in its name, while the update and duplicate tools use the singular "page".